A product manager scoping a support-desk integration needs to tell her team how large Zoom's mail interface is and which areas it covers.

The Mail reference in the partner-built Zoom plugin for Claude (`references/mail.md` in the `rest-api` skill, repository `anthropics/knowledge-work-plugins`) counts 41 Zoom Mail API endpoint operations, 26 path templates and 10 tags. A tag is a topic under which operations are grouped. The operations per tag are:

- Drafts: 6
- History: 1
- Labels: 6
- Mailbox: 1
- Messages: 10
- Messages.Attachments: 1
- Settings: 2
- Settings.Delegates: 4
- Settings.Filters: 4
- Threads: 6

Operations outnumber paths because one path can carry several HTTP methods. Messages is the largest group. The endpoints sit under the prefix `/emails/mailboxes/{email}/`.